**Which Slack conversations can write to workspace-wide notes?**

Only work in a public channel can add to the notes that Claude shares across a whole Slack workspace; there Claude reads and writes both those shared notes and the channel's own. A private channel gets the shared notes as read-only context, and anything Claude saves there goes into that channel's notes alone. A group DM is narrower still, with reading and saving both confined to the notes for that group DM. A different workspace keeps its own separate memory. These are the rules for channel notes and workspace notes in Claude Tag.